A startup founder has a Python web application already in use by customers. He wants it to start collecting data from websites, and he wants that ability added inside the application he already has.

The `apify-sdk-integration` skill in the Apify plugin for Claude fits this case. It integrates Apify into an existing JavaScript/TypeScript or Python application, and it does so using the `apify-client` package. The plugin's listing says to use it when adding web scraping, automation or data extraction capabilities to an existing app.

His application is written in Python, one of the languages the skill covers, and a JavaScript or TypeScript application would qualify too. A different skill in the same plugin, `apify-actorization`, converts a project into an Apify Actor, a serverless cloud program. The founder wants Apify brought into his application through `apify-client`, so `apify-sdk-integration` is the one that matches.